Code Review received two wording improvements in the Claude Code 2.1.273 release. Its suggested fixes were improved to say what the fix must keep working when other code depends on the behavior being changed. Its review comments that point to a second affected location were improved to state that location's issue in a full sentence instead of a cut-off stub.